**Copy setup link for another admin** is a button in a service's connect form in Claude Tag, where admins add connectors that give Claude its own credential for a tool it uses from Slack channels. The button produces a link to send to whoever holds the service's secret. That person opens the link, signs in to your Claude organization, and submits the credential there, so you never collect the secret yourself. Despite the button's name, the recipient doesn't need an admin role. Adding connectors requires the **Owner** role or the **Claude Tag Admin** permission.